In the Claude API Python SDK, `eager_input_streaming` is a top-level key of the tool dictionary, a sibling of `name`, `description` and `input_schema`. Setting it to `True` enables fine-grained tool streaming, so input arrives unbuffered and unvalidated and may be partial or invalid JSON. The dictionary goes in the `tools` list of `client.messages.stream(...)`.

```python
tool = {
    "name": "make_file",
    "description": "Write text to a file",
    "eager_input_streaming": True,
    "input_schema": {
        "type": "object",
        "properties": {
            "filename": {"type": "string", "description": "The filename to write text to"},
            "lines_of_text": {
                "type": "array",
                "description": "An array of lines of text to write to the file",
            },
        },
        "required": ["filename", "lines_of_text"],
    },
}
# client.messages.stream(..., tools=[tool], ...)
```